"Active (legacy)" is the lifecycle status of Claude Opus 5. The model can still be called, but it is no longer the current Opus model, a position now held by Claude Opus 5.6. Two dates frame its lifecycle. Claude Opus 5 was released on July 24, 2026, and its retirement will come not sooner than July 24, 2027. That second date is a lower bound, so it marks the earliest possible retirement and does not fix the day on which the model will be retired.